**Two requests to Claude Haiku 5.5, same scripted assistant line. One works, one gives a 400. The only difference is the order of the messages. Why would order matter?**

Position decides whether your line is a prefill, which is text that Claude continues. In the Claude Messages API, an `assistant` message that you wrote is a prefill only when it's the last entry in `messages`.

Not a prefill:

```json
[
  {"role": "user", "content": "Hello, Claude"},
  {"role": "assistant", "content": "Hello!"},
  {"role": "user", "content": "Can you describe LLMs to me?"}
]
```

A prefill:

```json
[
  {"role": "user", "content": "Hello, Claude"},
  {"role": "assistant", "content": "Hello!"}
]
```

Only Claude 4.5 and earlier models accept a prefill, provided they aren't retired on your platform. All others, Haiku 5.5 included, return a 400 error, listed as "Prefill not supported" on the Claude API errors page.